**Q: Do caching headers matter on the bootstrap endpoint for the Claude for Microsoft 365 add-in? We send no `Cache-Control` at all, so I assumed nothing gets cached.**

That assumption isn't safe. A response that carries `Last-Modified` and no `Cache-Control` can be stored by a cache too. If a cache between the add-in and your endpoint stores the bootstrap response, it can answer with an older copy, including an older `skills` array, the list of admin-provisioned skills. Serve the bootstrap response with this header so that no cache along the way answers in place of your endpoint:

```http
Cache-Control: no-store
```